`restart` is an optional boolean input of the `bash` tool in the `agent_toolset_20260401` toolset of Anthropic's beta Managed Agents API. When a call has `restart=true` and no `command`, the tool restarts the persistent bash session on the runner side instead of running a command. Subsequent calls made without `restart` run against the fresh session.

```json
{
  "restart": true
}
```